After rewriting a billing function, Tomasz notices that the explanation above it still describes the old rounding rule. He suspects other notes in the file have drifted the same way and would mislead the next reader.

The `comment-analyzer` agent in the PR Review Toolkit plugin targets this problem. Its focus is code comment accuracy and maintainability. It compares comments against the actual code, checks documentation completeness, looks for comment rot and technical debt, and identifies misleading or outdated comments. The plugin recommends it after adding documentation, before finalizing PRs with comment changes, and when reviewing existing comments, which is Tomasz's case. Requests that trigger it include:

```
"Check if the comments are accurate"
"Review the documentation I added"
"Analyze comments for technical debt"
```